**Timeline: from architecture talk to live rules in the tres-erp-rule-suggestions skill**

The tres-erp-rule-suggestions skill belongs to the TRES Finance plugin for Claude Code. It guides users through creating ERP rules, which map a crypto organization's transactions to entries in its chart of accounts. Its later steps run in a fixed sequence.

**Step 4: Discuss with User (Architecture First).** The skill tells Claude not to propose rules yet. Claude and the user first agree on five topics in order: inventory strategy, income/expense strategy, gain/loss and fees, ignore rules, and missing coverage.

**Step 5: Design Rules.** Only once the architecture is agreed does Claude draft a rule set. The proposal is a table:

| # | Rule Name | Conditions | Accounts |
|---|---|---|---|
| 1 | ETH Inventory | asset_class=Ether | inventory_account=... |

**Step 6: Get Approval.** Claude presents the final table and revises it with the user until the user approves it.

**Step 7: Create Rules via MCP.** The approved rules are written to `data/<org_name>/rules.json`. Claude checks every account UUID in that file against `chart_of_accounts.txt`, flags any that are missing, and looks for duplicate rule names. After the user confirms, each rule is applied through the tres-finance MCP server:

```graphql
mutation { upsertRule(rule: $ruleInput) { status } }
```

**Step 7.5: Validate Rules (optional but recommended).** Claude offers to export a fresh presync report, which shows how the rules map transactions to accounts. Four checks follow: `no_account_matched` should equal 0, meaning full coverage; clearing accounts should net close to zero; no unexpected accounts should appear; and the default rule should be catching only edge-case transactions.